**Q: I'm new to Claude Desktop plugins and deal with a lot of PDFs at work. Before I add the Avanquest PDF API Extension, could you run through what it can do?**

According to its Claude marketplace listing, the Avanquest PDF API Extension covers these features:

- converting PDFs to multiple formats, and converting back to PDF
- merging and splitting files
- compression
- page editing
- password protection
- watermarking
- advanced analysis of tags, forms, signatures and attachments

The plugin is an MCP (Model Context Protocol) server, which is how Claude Desktop gets access to outside tools, and its PDF tools run through the Avanquest PDF API. Several features match a named tool directly: watermarking has `pdf_add_watermark`, password protection has `pdf_password_protect`, and compression has `pdf_compress`.